**Q: Zoom Video SDK, native Win32. Order of calls from launch to video on screen?**

The Zoom plugin's UI Integration Guide for Zoom Video SDK Windows, in the anthropics/knowledge-work-plugins repository, gives this sequence:

1. Call `CreateZoomVideoSDKObj()`.
2. Initialize the SDK with params.
3. Create and register a custom delegate, the class that receives SDK callbacks (named `CustomZoomDelegate` in the guide).
4. Join the session.
5. When the user clicks the start-video control (`IDC_START_VIDEO`), call `startVideo()` to transmit your camera, `startVideoCanvasPreview(selfHwnd)` to see yourself, and `subscribeWithView(remoteHwnd)` to see others.
6. The SDK renders directly to those HWNDs, the window handles of the self and remote video panels.

Delegate registration comes before the join, and the three video calls come after it.